# `ZoomMtg.init()` compared with `ZoomMtg.join()`

Two calls bring a user into a meeting in the Zoom Meeting SDK Web Client View, the full-page Zoom interface built on the `ZoomMtg` singleton. The Zoom plugin's `zoom-meeting-sdk-web-client-view` skill lists the options of each. `init()` configures the SDK, and `join()` identifies the meeting and the participant.

**What they share.** Both methods are callback-based and accept two functions. `success` runs after a successful init or join, and `error` runs after a failed one. The skill's initialization flow calls `join()` from inside the `success` callback of `init()`.

**What is required.** `init()` needs `leaveUrl`, the redirect target after leaving. `join()` needs `signature`, `meetingNumber`, `userName` and `passWord`, the last with a capital W.

**Extras that belong to `init()`.** Its advanced options concern pages, endpoints and display:

- `loginWindow` sets the login popup size, which is `{width: 400, height: 380}` unless changed.
- `inviteUrlFormat` holds a custom invite URL format and starts as `''`.
- `helper` is the path to helper.html and also starts as `''`.
- `meetingInfo` is an `Array<string>` that selects the meeting info to display.
- `externalLinkPage` names the page for external links.
- `webEndpoint` is meant for ZFG environments.

**Extras that belong to `join()`.** Apart from its authentication parameters, `join()` has two optional strings. `recordingToken` provides local recording permission. `customerKey` carries a custom ID and has a limit of 36 characters.

A developer who wants a larger login popup therefore edits the `init()` call, while one who wants to attach a custom ID edits the `join()` payload.